To forecast storage growth for a Claude-based podcast show-notes generator, a developer is building a spreadsheet of how long leftovers stay in the bucket: superseded copies, listing reports and half-finished uploads.

The numbers come from the lifecycle rules in the Terraform setup file for an Enterprise Frontier Safeguards (EFS) customer-held Amazon S3 bucket on Claude Platform. For retained data:

- Noncurrent versions (older copies kept by versioning) under `slab/`, `media/`, `safeguards-data/slab/` and `safeguards-data/media/` expire after 3 days.
- Inventory reports under `inventory/` and `safeguards-data/inventory/` expire after 14 days, and their noncurrent versions after 3.
- Across the whole bucket, incomplete multipart uploads are aborted 7 days after initiation.
- Also bucket-wide, expired object delete markers are removed.

The four retained-data folder rules cover only noncurrent versions. These rules must be kept as written, or the bucket fails "Test setup" or a later check.